`POST /v1/files` uploads a file to Claude Platform. With cURL, the file travels in a form field named `file`, written as `-F "file=@path/to/file.txt"`. The documented upload request sends two headers, `x-api-key` and `anthropic-version: 2026-10-21`. It has no `anthropic-beta` header and no JSON `Content-Type` header, which sets it apart from the common header set used for Claude Managed Agents (beta) calls such as creating a session.

```bash
curl -X POST https://api.anthropic.com/v1/files \
  -H "x-api-key: $ANTHROPIC_API_KEY" \
  -H "anthropic-version: 2026-10-21" \
  -F "file=@path/to/file.txt"
```